During a late database slowdown, Lena asked Claude in Slack to write up the symptoms and include the on-call rotation's handle. The message went out with the handle in it, yet nobody on the rotation received an alert.

The wording of the request matters in Claude Tag, the product for tagging Claude in from Slack. An on-call rotation like Lena's is set up as a Slack user group. When Claude mentions the group, Slack notifies its members. When Claude writes the group's @handle as plain text, Slack notifies no one, and a request to include the handle can produce exactly that. Lena should ask Claude to notify the group:

```text
@Claude summarize the symptoms in this thread and notify the on-call group.
```

Claude then mentions the group, and Slack alerts its members.